**Q: I'm new to MCP. If shared storage or sticky routing solves the cross-instance problem, why was a new mechanism needed at all?**

Both approaches share two weaknesses, according to MCP proposal SEP-2322 (created 2026-02-03). They rely on an SSE stream, which causes problems in environments that cannot support long-lived connections. They also keep an instance of the tool in memory on one particular server indefinitely. That second point hurts most with elicitation, where the server asks the user for input in the middle of a tool call. The wait is unbounded: the answer could arrive after days or months, or never. SEP-2322 is Final and preserved as a historical record of the accepted design, so the current MCP specification is the authority on present requirements.